Authors of complex Claude Code hooks are advised to follow eight habits. At run time, hooks should not depend on execution order, should have timeouts suited to their type, should report errors clearly and gracefully, and should let users bypass them when needed. In maintenance, authors should document advanced patterns in the README, test edge cases and failure modes thoroughly, monitor execution time, and put hook configuration under version control. These eight points form the best-practices list in `references/advanced.md` of the plugin-dev plugin's hook-development skill.